Whether session risk reviews are offered, how long their results are kept, and which time zone they follow are three separate choices on a self-hosted Claude Managed Agents server. The feature is risk detection. Offering it is `risk_detection.serve`, or `CMA_RISK_DETECTION__SERVE` as a variable. Retention is `risk_detection.retention_age`, or `CMA_RISK_DETECTION__RETENTION_AGE`, and the deletion it starts can't be undone. The time zone is `console.timezone`, or `CMA_CONSOLE__TIMEZONE`. If you deploy with Docker Compose or Kubernetes, skip the variables and edit the settings file.